`chatway-customer-context` is a skill in Shopify Customer Support by Chatway, a plugin from the Claude marketplace. Its purpose is to understand a customer's history, previous issues and past interactions in Chatway before responding. The skill's description says to use it when asked for customer history, repeat issues, account context or a handoff brief.